Rewriting an old user message and then resending the conversation with its thinking blocks gets a 400 error from Claude Fable 5.2. The same happens after a mid-conversation change to `system` or `tools` when thinking blocks go back with the request. Every request to the model is examined for these edits, and the mechanism is called the prefix check. Teams arriving from Claude Opus 5.6 whose code already passes it there can skip retesting, since both models check for identical edits to earlier turns.